**I deleted the files that Claude Desktop put on our Linux server, and they came back. What am I missing?**

Claude Desktop most likely reconnected. For SSH sessions, which run Claude Code on a remote machine, Desktop installs Claude Code and a helper program (the `server` process) under `~/.claude/remote/`. It installs both again the next time it connects, and it can reconnect on its own.

To remove the two programs for one user on a Linux or macOS remote machine, begin by quitting Claude Desktop on every computer that the user connects from. A laptop left running Desktop can bring the programs back. Once Desktop is closed everywhere, end the Claude Code processes, then the helper, then any background programs that Claude Code started, and delete `~/.claude/remote/`.